**Q: We're past diligence and heading toward closing. What does the corporate-legal plugin offer for the disclosure schedule and for tracking what's left?**

Two commands in the M&A module of Anthropic's Corporate Counsel Plugin (`corporate-legal`, in claude-for-legal) cover this:

```
/corporate-legal:material-contract-schedule
/corporate-legal:closing-checklist
```

The first builds the material contracts disclosure schedule from diligence findings, following the definition in the purchase agreement. The second produces a closing checklist that shows what is blocking closing and what the critical path is. The checklist is self-updating: it ingests from diligence and from schedule builds, so findings from those steps flow into it. Both results are drafts for attorney review, as all of the plugin's outputs are.